# Incident review: a request builder that trimmed too much

**Context.** A reporting service calls `claude-opus-5-6` on the Claude API through the Python SDK. It uses programmatic tool calling, in which Claude writes code that runs in a code execution container and calls the service's own tools. The feature needs the code execution tool at version `code_execution_20260120` or later. When the code calls a tool, the API pauses, and the service sends a continuation request that carries the result.

**What changed.** A refactor moved continuations into a shared helper designed to keep payloads small. The helper left out `container`, sent only the service's custom tools, and kept only the newest message.

**Finding 1: the missing container.** The API rejected the continuations. When programmatic tool calls are pending, the ID in the paused response's `container` field is required. The fix passes it to `client.messages.create` as `container="container_xyz789"`, which reuses the container holding the paused code.

**Finding 2: the shortened `tools` list.** Paused code cannot resume unless the code execution tool is still declared. The helper now resends the first request's array unchanged: `{"type": "code_execution_20260120", "name": "code_execution"}` plus every custom tool with its `allowed_callers`. This matters past the moment of resumption, because whatever `tools` the continuation sends become the definitions that Claude and the running code can use until the turn ends.

**Finding 3: the clipped history.** A continuation carries the full conversation, in this order:

1. The user's original request.
2. The paused assistant turn, with its `text` block, its `server_tool_use` block named `code_execution`, and its `tool_use` blocks, each keeping `caller` with `type` and `tool_id`.
3. The user message with the tool result.

**Follow-up.** The helper now stores the container ID, the `tools` array and the message history together whenever a response pauses.